**Q: My understanding is that the `validate-plugins` action in anthropics/claude-plugins-community doesn't carry its own copy of the marketplace schema. Have I got that right?**

You have. The action is designed for zero schema maintenance, and it has no vendored or fetched JSON Schema to keep in sync. The source of truth for the marketplace and plugin schema is the Zod definition inside the `@anthropic-ai/claude-code` package. On every run, `validate-plugins` installs that package fresh and uses the package's own command as the canonical correctness check, which is step 20 of the action:

```
claude plugin validate <marketplace.json>
```

Because the schema comes from the freshly installed CLI, step 20 tracks upstream, and nobody has to update a schema file by hand.